**It's only debugging, so can I log everything?**

*While chasing a bug in my Model Context Protocol (MCP) integration I figured I'd dump every value into the logs, API keys and all. Security stuff can wait until the bug is fixed, can't it?*

Security still applies while you debug an MCP integration, in two areas.

The first is **sensitive data**. Sanitize your logs, protect credentials such as those API keys, and mask personal information.

The second is **access control**. Verify permissions, check authentication, and monitor access patterns.

Sanitizing matters all the more because log excerpts and configuration files are among the things you provide when asking for MCP help. MCP's Security Best Practices guide gives a full treatment of attack vectors and mitigations.